# How code-level options combine with file settings (Python Agent SDK)

Configuration can reach a Python Agent SDK run from settings files, from code and from managed policy. Permission rules accumulate: whatever the user, project and local files contain is joined by the rules supplied in code through `allowed_tools` or `settings`. A single value set in both places usually resolves in favor of code, since Claude Code prefers the one in `settings` for most such values. If a programmatic option appears to have no effect, managed policy settings may be the reason, because they outrank most programmatic options.